A 20-minute screening call, then a working interview, then a short final talk on terms and start date: this sequence is described as two owner-run stages plus a work sample. It is intended for companies of fewer than about 25 people, where neither a recruiter nor a skip-level interviewer exists. Claude offers it, subject to the user's confirmation, as the small-company default in the job-post-builder skill of Anthropic's Small Business plugin when no process has been decided yet.